**How much freedom do we have over the look of the Claude OAuth button?**

Two choices are yours: the light or the dark version, and the button's size. Everything else is fixed. Both versions put the Claude logo before the words, and you may not change the font, the colors, or how large the logo is compared with the text. A larger dark "Log in with Claude" button is fine; one recolored to your palette, or one with a shrunken logo beside full-size words, is not. The sign-in button and the Linked billing button share this design and these limits.

Keep in mind that Claude Platform OAuth is a Beta Service: it is prerelease software, its endpoints, parameters and behavior can change, and it might not be suitable for production use.